`VIDEO_SDK_SESSION_NAME` and `VIDEO_SDK_USER_NAME` are the two variables marked "Runtime" in the Video SDK iOS reference of the Zoom plugin, a partner-built Claude plugin in Anthropic's knowledge-work-plugins repository. `VIDEO_SDK_SESSION_NAME` holds the session/topic identifier and is generated by the application workflow. `VIDEO_SDK_USER_NAME` holds the session display name and is derived from the app identity or profile. Both apply to iOS apps that use the Zoom Video SDK.